Transcripts in Enterprise Frontier Safeguards (EFS) are readable copies of prompts and responses. A customer's own EFS bucket receives them only for requests that lead to a Safety Case, the kind of record that the customer's team reviews. When a request in that customer's traffic leads to no Safety Case, the bucket receives no Transcript for it.